**Q: I heard the instrument-data-to-allotrope skill has an example of turning ELISA results into a flat CSV for LIMS upload. Is that so, and which columns does it show?**

You heard correctly. The skill, part of the bio-research plugin in Anthropic's knowledge-work-plugins repository, has an illustrative usage example in which a user asks, "Convert this ELISA data to a CSV I can upload to our LIMS" (laboratory information management system). In the example, Claude parses the plate reader data and generates a flattened, 2D tabular CSV with these columns:

- `sample_identifier`
- `well_position`
- `measurement_value`
- `measurement_unit`
- `instrument_serial_number`
- `analysis_datetime`
- `assay_type`

The example ends with validation against common LIMS import requirements.